**New `/status` warnings in Claude Code 2.1.359**

`/status` gained three kinds of warnings on January 5, 2027:

- Encoding: CLAUDE.md, rules, skills or agents saved as UTF-16. For CLAUDE.md and rules, the warning also appeared at startup.
- Rule files: ones that load for every file, or may not load, because their frontmatter has an unclosed quote or another broken line, or their `paths` have an unclosed bracket or brace.
- Managed `sandbox` settings: ones that don't count because another managed source comes first. `claude doctor` showed this warning too.